**Q: A plating shop is already set up as a vendor in our NetSuite, so Claude for Manufacturing will treat it as approved when sourcing, right?**

It won't on that basis alone. The `supplier-quote-request` skill lists a vendor found in ERP vendor records but absent from the `### Approved suppliers` table in `## Plant context` as "not confirmed approved". The reason is that the ERP holds vendors, not which ones are approved for what.

The opposite mismatch has its own label. An approved supplier ID that is missing from the vendor records is listed as "approved in Plant context, not found in vendor records". In that case a name or a contact may be missing, and the buyer needs to know before anything is drafted to that supplier.